**Q: `drawing_revision_priced_to` is marked required but typed string or null. When can it be null in a claude-for-manufacturing geometry estimate?**

Only where there is no drawing. The field names the drawing revision that every feature in the estimate was read from, so whenever a drawing exists it holds that revision.

The contract gives two no-drawing cases. On path A, the package has text specifications only, and the estimate then supports a ROM (rough order of magnitude) figure only. On path C1, the package has a STEP or other 3D file without a drawing, and each feature's `source_ref` names the STEP file.